**Using Claude Code on a Claude Pro plan and moving to Claude Max**

Claude Pro subscribers became able to use Claude Code on June 4, 2025, when version 1.0.11 added Pro as a supported subscription. For people who wanted to change to a Claude Max plan, that release also included a command meant to make the switch smoother. The command is `/upgrade`.